**Can Claude tell me which parts make up an assembly using Motherboard, or does it only find individual records?**

It can do both. Through the Motherboard connector, Claude can look up and search four kinds of records in your company's Motherboard workspace: service tickets, equipment, parts and assemblies. It can also follow the relationships between them. The example in the connector's listing is the one you are asking about: which parts go into an assembly, and how many. So a question such as "what parts are in this assembly, and in what quantities?" is within the connector's scope, as is a plain search for a ticket or a part. Motherboard is a service knowledge platform for field service teams, and Claude's access to it is read-only.